# Fast mode and the session's model in Claude Tag

Claude Tag is Claude working inside Slack, where a session is the working context behind one conversation. Fast mode makes a session produce output more quickly in exchange for a higher cost per token. Three messages control it:

```text
@Claude !fast
@Claude !fast on
@Claude !fast off
```

The first two are equivalent and enable fast mode. The third restores standard speed. Anything else typed after `!fast` turns the message into an ordinary prompt, so no speed change happens.

Because fast mode runs on Opus models, the command can affect the model as well as the speed. A session already on an Opus model keeps that model. A session on a different model, Sonnet for instance, moves to the newest Opus model you can use. Being on Opus is necessary but not sufficient: in either case, replies get faster only when that Opus version supports fast mode.

The model switch outlasts fast mode. After `!fast off`, a session that was moved from Sonnet remains on the Opus model, and returning requires asking Claude to switch models. You can see the session's current model in the footer of each Claude reply.

Sometimes the switch fails. If the session was on a non-Opus model and the confirmation reads only `Fast mode is on for this thread.`, with no new model named, Claude was unable to change models. The session continues on its existing model at standard speed. One reason this happens is that the models you can use include no Opus model.